**Q: What does Anthropic point to when it says Claude Science is fit for scientific work?**

Anthropic's product guide names five design choices that it says make Claude Science suitable for scientific work:

1. Persistent kernels, which keep a loaded dataset in memory across an analysis.
2. Full provenance on every artifact, so figures, tables, reports and notebooks carry their history.
3. A background reviewer, a separate agent that flags claims it cannot trace to evidence.
4. Plans before actions with visible permissions, meaning that a step-by-step plan waits for approval before executing.
5. Built-in biosecurity safeguards, included because biology is a dual-use domain.